An application appends a progress update for a test job and is cancelled before Claude responds to it. The end of `messages` holds a running result that reads `Job 12: 120 of 228 tests done so far. FAILED test_login`. Adding another result for the same call is wrong here, and overwriting it carelessly discards that output. With async tools on the Claude Messages API, the fix is to replace the last result with a `failed` one that keeps the text:

```json
{
  "type": "tool_result",
  "tool_use_id": "toolu_01",
  "content": "Job 12: 120 of 228 tests done so far. FAILED test_login. This tool call was stopped before it finished. Its outcome is unknown.",
  "status": "failed"
}
```